To find the newest build of a tenant-inquiries plugin, a property manager's script fetches the history and sorts it by the version numbers in each manifest. String sorting puts 1.10.0 before 1.9.0, so the script picks the wrong build.

No sorting is needed with the Plugins API, which is available to Claude Enterprise organizations. `GET /v1/organizations/plugins/{plugin_id}/versions` returns a plugin's versions ordered by `created_at` descending, newest first. The first item is the version that the plugin's `latest_version_id` field identifies, so the script can take it directly.

The `limit` parameter accepts values from 1 to 1,000, so `limit=1` is enough here. The request needs an Enterprise Admin API key with the `read:plugins` scope. The newest version is not necessarily the one members receive; the plugin's `served_version_id` identifies that one.